**"Invalid params for ui/download-file" on an image export**

*My MCP App's image export fails in Claude with `Invalid params for ui/download-file`. Text files save without trouble. What am I doing wrong?*

That text in the error's message means your app sent a malformed request to `app.downloadFile`, and the promise rejected. Two causes to check are a `blob` that isn't standard base64 and an item that has no `uri`. Since your image is binary data, start with the `blob` field: encode it as standard base64 with no `data:` prefix. Then confirm that every item in `contents` has a `uri` that ends with a name and an extension, such as `file:///chart.png`. These aren't necessarily the only causes, so review the whole request if both look right.